**Q: I've used Claude for years and always split a job into parts and prompt each one. I still have to do that with Claude Fable 5, don't I?**

Mostly not. Anthropic says Claude Fable 5 needs far fewer of those intermediate prompts, so in Claude Cowork you can delegate a complete job by describing the goal. A step-by-step prompt can limit the model to the steps you thought of, whereas a goal gives it room to find a better path.

The exception is work where the process itself matters to you. If a metric has to be calculated the exact same way each time, Anthropic advises writing out the steps yourself. When the outcome is what matters, describe the goal and let Claude do the rest.